An activity created at precisely 12:00:00Z has to fall in one polling window, not two and not none. On the Compliance API Activity Feed of Claude Platform, sharing the boundary timestamp achieves this:

```text
earlier: created_at.gte=2026-04-20T11:00:00Z  created_at.lt=2026-04-20T12:00:00Z
later:   created_at.gte=2026-04-20T12:00:00Z  created_at.lt=2026-04-20T13:00:00Z
```

The earlier window's `created_at.lt` excludes that instant and the later window's `created_at.gte` includes it. Such clean tiling has one blind spot, namely any activity that gets indexed only once its window has closed.